Repeated 404 errors on continue requests can trace back to a Claude API create request that succeeded in appearance only. To preserve a running async tool call after threshold compaction (beta), a developer might leave the older messages ahead of the summary. The API answers, but no message thread is stored, and the response doesn't mention it. Moving the call's turns after the summary doesn't help either, because later results still aren't accepted. A thread that begins at a `compaction` block tracks no running calls, so send the full conversation without `thread` instead.